A hotel-laundry services group plans one company-wide events dashboard. Its routing division has been collecting Claude events for months, and the central developer has drafted a script to copy that backlog by hand, expecting history to begin only on launch day.

The script can be dropped. The division is a linked Claude Console organization with Enterprise Frontier Safeguards (EFS), so its Compliance API has been on and recording since it accepted the terms. When the Claude Enterprise parent organization turns on the Compliance API, two things follow. Recording starts for every linked organization under the parent. A key for the parent organization can also read the routing division's activities, earlier ones included.

With the `read:compliance_activities` scope, that parent key reads the Activity Feed at `GET /v1/compliance/activities` for the parent and all linked organizations.